The legal-clinic `memo` skill, from Anthropic's anthropics/claude-for-legal repository, tells Claude to state every legal issue as a full question instead of a topic label. Its example rejects "habitability" in favor of "Can the client assert a habitability defense to the eviction based on the broken heater, and if so, does it offset the rent owed?" Where a case presents multiple issues, each receives its own IRAC block of Issue, Rule, Application and Conclusion.